Project file IDs with the `claude_proj_file_...` prefix have their own 404 body in the Claude Compliance API: `No file is found with the provided id.` The type is `not_found_error`. This response can appear while the file still exists, because each save gives the file a new ID, and an ID from before the last save usually fails. To get the current ID, list the project's attachments:

```text
GET /v1/compliance/apps/projects/{project_id}/attachments
```